**Service account endpoints: required credential (Claude API)**

The service account endpoints under `/v1/organizations/service_accounts` in the Claude API all share one authentication rule. There are eight of them: create, list, get, update and archive a service account, and add, list or remove its workspaces. Each requires an OAuth access token with the `org:admin` scope. The token can come from a workload identity federation rule or from the following command:

```
ant auth login --scope org:admin
```

Admin API keys are not accepted by any of the eight.